**A Claude response that breaks off before the task is finished**

Output from the Claude API sometimes ends in the middle of the requested material, for example partway through the last of several stories. This can happen when generation runs into the token cap that the request set for its output. The response reports such a case in its `stop_reason` field, which then carries the same name as the request parameter that imposed the cap: `max_tokens`. With the Anthropic Python SDK, a comparison on the returned message detects it:

```python
# message comes from client.messages.create(...)
if message.stop_reason == "max_tokens":
    print("The reply reached its limit and may be cut off.")
```